**The Messages response in Linked billing**

The response to a successful Linked billing request is a normal Claude API response, and nothing in it identifies the organization that was charged. Linked billing is the Claude Platform OAuth beta feature that bills requests to a customer's Claude organization. To learn who paid, check the Claude Console: the customer's Linked platforms page shows your app's spend, and on your User profiles page a customer-billed request is left out of **Your spend**.